**I put `ANTHROPIC_PROFILE` in our managed `env` block so everyone would get it, and Claude Code isn't reliably picking it up. Where should it go?**

Set it in the shell or service that starts Claude Code. For sessions that support Anthropic profiles or federation credentials, `ANTHROPIC_PROFILE`, `ANTHROPIC_CONFIG_DIR`, and the Workload Identity Federation variables belong in that launching environment. Leave them out of both kinds of managed `env` block: server-managed (configured in the claude.ai console on Team and Enterprise plans) and endpoint-managed (deployed through MDM or `managed-settings.json`). Timing is the reason. When Claude Code connects directly to `api.anthropic.com`, it looks for these credentials before either block has been applied, so a value placed there can be missed.